**I assumed deleting my Claude-made Android widget also wipes whatever it sent to Claude. Is that how it works?**

It isn't. Requests the widget already sent to Claude are kept according to Anthropic's data retention practices, even after you delete the widget. That includes safety checks, in which Claude can check what a widget sends out. Tapping "Delete widget" on the widget's page removes the widget, its artifact, its copies on your other devices and usually its scheduled task, but those earlier requests still follow the retention practices. Home screen widgets made by Claude in the Claude app for Android are in beta on the Pro, Max and Ultra plans.